**I'm writing an MCP client by hand against version 2026-07-28. Can I state the protocol version once and leave it off later requests?**

No. Under Model Context Protocol (MCP) version 2026-07-28, every request carries both the protocol version and the client capabilities in its `_meta` field. On a `tools/call` request, that part of `params` looks like this excerpt:

```json
"_meta": {
  "io.modelcontextprotocol/protocolVersion": "2026-07-28",
  "io.modelcontextprotocol/clientCapabilities": { "elicitation": {} }
}
```

There's a matching rule on the way back: every result has a `resultType` field. A finished tool call, for instance, returns `"resultType": "complete"` inside its `result` object. Build your client to attach `_meta` to each request and to expect `resultType` on each result.